`additionalContext` is an output field of Claude Code's SessionStart hook, the hook that runs when a session starts or resumes. Its value is a string, and Claude Code adds it to Claude's context at the start of the conversation, before the first prompt. JSON is optional when context is all the hook provides, since plain text that a SessionStart hook writes to stdout is also added to Claude's context.

```json
{
  "hookSpecificOutput": {
    "hookEventName": "SessionStart",
    "additionalContext": "Current branch: feat/auth-refactor"
  }
}
```